**Incident write-up: a list cleanup cut off a customer's Linked billing connection**

This fictional write-up concerns an app that uses Linked billing, a Claude Platform beta feature in which customers link their organizations and Anthropic charges them for requests the app bills to them.

*Background.* The app had reached **Active**, meaning any eligible customer could link to it. The team then submitted a change, and the OAuth apps page in the Claude Console showed **In review**, the status used while Anthropic reviews an app or a change to it. (The other two statuses are **Testing**, for unpublished apps, and **Not approved**.)

*Sequence.*

1. An administrator tried to delete an old entry from the **Test users** list. The Console blocked it because the **Settings** tab had unsaved edits.
2. She clicked **Discard**; **Save changes** would also have cleared the block.
3. She removed the address and confirmed with **Remove**. She expected to reconsider before saving, but a removal needs no **Save changes** click.
4. Within about 10 seconds, the typical delay, new requests billing one customer's organization were refused with `user_profile_billing_not_authorized`. Some requests using that connection's access token returned `401 authentication_error`.

*Cause.* Removing a test user ends every connection to the app that the person approved. During a live app's change review, those can include a connection to a customer's organization, as happened here.

*Team rule adopted.* Before clicking **Remove**, the administrator asks the test user which organizations they linked, and treats the confirmation prompt as the final step.